The Apache License, Version 2.0 covers contributions to anthropic-sdk-python, the GitHub repository of the Anthropic SDK for Python. Its CONTRIBUTING.md states: "By contributing to this repository, you agree that your contributions are licensed under the Apache License, Version 2.0". For the license itself, the contributor guide points readers to the repository's `LICENSE` file.